An event-ticketing console shows a spinner beside everything it sends to an agent. Chat messages clear properly, but the seat-lookup results that the console returns spin forever. The code treats the first echo as "queued" and waits for a second one.

In Claude Managed Agents, `user.message` and `user.interrupt` appear on the session stream first with `processed_at` as `null`, then with a timestamp. Three types skip that queued phase: `user.define_outcome`, `user.custom_tool_result` and `user.tool_result`. They are processed on receipt and echoed back with `processed_at` already filled in. A UI that assumes the first sighting is always `null` never clears for them.

Check the value instead of counting sightings, and treat a populated timestamp on first sighting as immediate acknowledgement. In the TypeScript SDK's stream loop, with `onProcessed` as the console's function:

```ts
if (event.type === 'user.custom_tool_result' && event.processed_at != null) {
  onProcessed(event.id, event.processed_at)
}
```